Residents point a phone at a yogurt cup or a broken lamp, and a recycling-guide app says which bin it belongs in. The app ran on Claude Haiku 3.5, and its developer had bolted on a separate captioning service that turned each photo into a sentence for the model to read. Whenever the caption missed a detail, the bin advice was wrong.

That extra hop stopped being necessary on February 24, 2025, when Anthropic added vision support to Claude Haiku 3.5. Vision support enabled the model to analyze images, so the app could send the photo itself to Claude Haiku 3.5 and keep the model it already used. Three days later, on February 27, 2025, the Messages API also began accepting images referenced directly through a URL instead of base64-encoded data.